Opening a conversation with Claude in VS Code does not require clicking one of the Claude icons, because the Command Palette offers another route. On a Mac the palette shortcut is `Cmd+Shift+P`, while Windows and Linux use `Ctrl+Shift+P`. The command that opens the Claude Code extension's chat panel from the palette is named **Claude Code: Open in New Tab**.